**Can the `@path` trick in `ant` be used anywhere on the command line, or only in certain spots? Any security catch?**

The `ant` CLI for the Claude API expands `@` file references, which inline a file's contents into a request field, in a JSON or YAML document passed on stdin and in a structured flag value such as `--message`. The form is the same in both: put `@` in front of the path and quote the whole thing.

```yaml
system: "@./prompts/researcher.txt"
```

Within a `--message` value, it looks like `data: "@./scan.pdf"`.

The catch concerns stdin documents. Such a document can name any file that you can read, and `ant` sends that file's contents in the request. Accept one only from an origin that you trust as much as your own command line.